`GetMeetingCameraHelper(targetUserId)` starts the remote camera control flow in the Zoom plugin's Meeting SDK example, returning an `IMeetingCameraHelper` for one participant's pan-tilt-zoom camera. A null result means the user was not found or has no controllable camera. With a valid helper, the example proceeds at once if `CanControlCamera()` is true; otherwise it calls `RequestControlRemoteCamera()` and waits for the result callback.

```cpp
m_currentCameraHelper = m_videoCtrl->GetMeetingCameraHelper(targetUserId);
if (!m_currentCameraHelper) {
    return;
}
if (m_currentCameraHelper->CanControlCamera()) {
    OnCameraControlGranted();
} else {
    m_currentCameraHelper->RequestControlRemoteCamera();
}
```